A self-hosted sandbox in Claude Managed Agents (beta) runs the agent's tool execution in your own infrastructure or VPC. It has three ingredients. The first is an environment whose config has the self-hosted type:

```
config:{type:"self_hosted"}
```

The second is the `ANTHROPIC_ENVIRONMENT_KEY`. The third is a worker, which you run either through the SDK with `EnvironmentWorker.run()` or from the `ant` CLI with `ant beta:worker poll`.